**Writing the guess down first**

Results meetings for an insurance-FAQ bot built on Claude always end the same way: the numbers arrive, and an explanation is found for them afterwards. No idea ever gets declared a failure.

A Claude cost-reduction search makes the optimizer, whoever or whatever proposes each round's change, predict before it measures. For every cell (one configuration under test), the round's proposal must state:

- a point estimate and an 80% interval for score;
- a point estimate and an 80% interval for cost;
- named falsifiers, in the form "if X happens, the lever is dead; say so."

After the round, outcomes are compared with the intervals. When results miss, the next round's intervals are shifted and widened. With this in the bot team's proposal template, an edit that trips its falsifier is reported as dead.